**Team memo: adding memory to our Claude support assistant**

Our support assistant starts every ticket from zero. I propose enabling the memory tool, an Anthropic-provided tool through which Claude stores and retrieves files across conversations.

**Why it fits.** The tool has three use cases, and each matches something we want:

- Maintaining project context across multiple agent sessions, so a multi-day task does not restart.
- Applying lessons from past interactions, decisions, and feedback to new tasks, so an agent's correction can inform the next ticket.
- Building up a knowledge base over time, such as guidelines and refund policies.

**What one ticket would look like.** A support agent asks for help with a reply. Claude calls `view` on `/memories`, the directory path it uses for memory, and our application sends back the listing. Claude then calls `view` on the files that look relevant, and our application returns their contents. Claude writes its response using that material. That first directory check needs no prompting from us: on a supported model such as `claude-opus-5-6`, Claude performs it automatically before a task whenever the tool is enabled.

**Compatibility.** All Claude 4 and later models support the tool. It is stable on the Claude API, on Amazon Bedrock (bedrock-runtime included), on Claude Platform on AWS, on Microsoft Foundry, and on Claude Models on Google Cloud in both its Anthropic managed and Google managed forms.

**Our share of the work.** We write the handler that runs Claude's requests, provide the storage behind it, and restrict operations to `/memories`.